**A real Claude Code command is missing from the menu or is rejected**

You may know that a slash command exists in Claude Code, find no trace of it in the `/` menu, submit it anyway, and get back either "Unknown command" or an explanation of why you can't use it. "Unknown command" therefore doesn't always mean a misspelling. Claude Code omits most of the commands you can't use from the menu, and both responses are what it gives for a command that isn't available to you.